**Q: Claude Enterprise, HIPAA configuration on. What do the availability labels for Claude Code and Cowork features mean?**

Under the HIPAA configuration, the organization setting that brings local Claude Code and Cowork sessions under your Business Associate Agreement (BAA), each feature has one of three availability values:

- **Available:** Members can use it without any action from an Owner. A feature that lives inside Cowork or the Code tab of Claude Desktop becomes available only after an Owner turns on Cowork or the Code tab.
- **Off until an Owner turns it on:** The feature is off by default, and an Owner can enable it in Organization settings.
- **Not available:** The feature is off, and no setting turns it on.

These labels describe access only. Whether the BAA covers the feature is a separate value.